**Once a user's migration entry says `complete`, it's final, right? I'd like to stop checking those machines.**

It isn't final. When you migrate Claude Desktop from a cloud provider to Claude Enterprise, Claude Desktop 4.16336.0 and later records progress in `history-import-status.json`, and a finished entry there can change afterward. A Claude Desktop update, or a new migration step that Anthropic turns on, can move a `complete` entry back to `in_progress`.

Entries marked `nothing_to_copy` can change too. If the `reason` is `no_third_party_profile` (the user account has no chats or sessions folder from the cloud provider app) or `no_third_party_sessions` (the folder holds no chats or sessions that Claude offers to migrate), the entry changes once the user creates chats or sessions with your cloud provider.